Access from Claude Code to the whole JFrog Platform, described as reliable and native, is what one JFrog-made marketplace listing says its plugin provides. That access comes alongside an integration of JFrog Platform Skills and MCP tools with simple authentication. The plugin in question is the official JFrog plugin, found in the Claude plugin marketplace.